# Design Review: Proposed Changes to Our Claude Code Plugin Catalog

A teammate proposed four additions to the company's Claude Code marketplace, the `marketplace.json` catalog that developers add and install plugins from. All four assume a catalog field that Claude Code doesn't have. The comments below give the nearest supported option for each. Managed settings, mentioned twice, are the settings an admin applies across an organization's machines.

**Proposal 1: make the linting plugin install itself for everyone.**
Declined as written. An entry has no field that installs or enables its plugin without a request from the user. Ask the admin to handle this fleet-wide through managed `enabledPlugins`.

**Proposal 2: block developers from using other marketplaces.**
This belongs outside the catalog too. A marketplace can't limit what else its users install. The allowlist is `strictKnownMarketplaces`, which the admin sets in managed settings.

**Proposal 3: show the data-science plugins only to the data-science group.**
The catalog can't filter by viewer. With no audience field on entries, every person who adds the marketplace gets the complete list. Move those plugins into a second marketplace and host it for that group.

**Proposal 4: label the old changelog plugin as deprecated.**
Deprecation isn't a state that Claude Code marketplaces support. The available route is removal: take the entry out, map the plugin's name to `null` in `renames`, and decide whether to set the optional `forceRemoveDeletedPlugins`.

**Outcome:** Proposals 1 and 2 go to the admin as managed-settings requests. Proposals 3 and 4 stay with the marketplace owner, one as a new marketplace and one as an edit to the existing catalog.